A participant in a device trial reports a reaction on a Tuesday, and the study coordinator wants to know when the outside expert watching safety should see it and how long that person stays involved. That expert is the Independent Safety Monitor (ISM), a physician, nurse or other individual with relevant expertise. The protocol template in the clinical-trial-protocol skill of Anthropic's anthropics/healthcare repository explains how the ISM provides timely, independent monitoring: by reviewing adverse events immediately after they occur or are reported, with follow-up through resolution. The review of this reaction should therefore happen right after the report, and the ISM follows it until it resolves. When making recommendations on the safe continuation of the study, the ISM evaluates both individual participant data and cumulative participant data.